**Worked example: two routes to a connected connector**

Suppose a team runs a notes product with a connector listed in Claude, and its listing's slug is `example-notes`. The team is adopting signing in with Claude, which is in beta, and wants to cover people who start in Claude as well as people who start in the product.

*Starting in Claude.* Here a new user signs up while adding the connector. The team rehearses this with its test server added as a custom connector and `idp_hint=claude`, the parameter that asks the server to sign the person in with Claude, on the authorization URL. A correct run shows Claude's approval page first, then the team's sign-up steps, then its permission screen, where the tester allows Claude to access the new account. A product without sign-up steps would go from approval on to the permission screen. The tester also verifies that the privacy policy and terms came up before the account existed. Allowing access returns the browser to Claude with the connector connected, and the tester removes the custom connector. Real users still see no dialog box offering **Continue with Claude** until the team tests it and asks Anthropic to turn it on for the listing.

*Starting in the product.* Another person signs in on the team's own site. Their Claude gains no connector from that sign-in. The team therefore adds a **Connect to Claude** button to the page shown after sign-in. The link follows the pattern `https://claude.ai/directory/connectors/SLUG`, which for this listing becomes:

```text
https://claude.ai/directory/connectors/example-notes
```